# Decision guide: update the session or start a new one?

A Claude Managed Agents session mounts GitHub code through `github_repository` entries in the `resources` array of `sessions.create()`. Some later changes fit within the running session and others need a fresh one.

**Adding, removing or swapping a repository: new session.** A repository is attached for as long as the session lives, and the mounted set cannot be altered partway. If a job may touch several projects, list them all at creation, since a session accepts one `resources` entry per repository.

**Replacing a repository's token: same session.** The `authorization_token` can be rotated while the session runs. In TypeScript:

```ts
client.beta.sessions.resources.update(resource_id, {session_id, authorization_token})
```

Session creation returns each resource's `id`, and `resources.list()` returns it too. Rotation involves nothing inside the container, because the token was never there. An Anthropic-side git proxy attaches it to `git pull`, `git push` and GitHub REST requests for the attached repository after they exit the sandbox, out of reach of any code the agent runs.

**Loading changed skills: new session.** In cloud sandboxes, skills under a repository's root `.claude/skills` directory are read once, from the checkout made at session start.

**What a restart costs.** Mounted repositories are cached. A later session that uses a repository seen before starts faster, which applies to the repositories carried over when you recreate a session to add another one.

| Change | Action |
|---|---|
| Different set of repositories | Create a new session |
| New `authorization_token` | Call `resources.update` |
| Updated `.claude/skills` content | Create a new session |